# How to fetch one group from the Claude API with curl

When you already know a group's ID and want its details, use the Claude API's Get Compliance Group endpoint, `GET /v1/compliance/groups/{group_id}`. Each request retrieves one group.

**1. Put the group ID in a shell variable.** The endpoint has exactly one path parameter, `group_id`. It is a string containing the group's tagged ID, which looks like `rbac_group_abc123`. Use the whole ID, including the `rbac_group_` part.

```bash
GROUP_ID=rbac_group_abc123
```

Replace the sample value with the ID of the group you want.

**2. Make your compliance API key available.** The command in step 3 reads the key from an environment variable named `ANTHROPIC_COMPLIANCE_API_KEY`, so set that variable in your shell first.

**3. Send the request.**

```bash
curl https://api.anthropic.com/v1/compliance/groups/$GROUP_ID \
    -H 'anthropic-version: 2026-10-21' \
    -H "Authorization: Bearer $ANTHROPIC_COMPLIANCE_API_KEY"
```

Notice where the credential travels. This command places the compliance API key in the `Authorization` header as a Bearer token, and it sends no `x-api-key` header at all. The `Authorization` line uses double quotes so that the shell substitutes the value of the variable; the version line has nothing to substitute and uses single quotes.

**4. Read the result.** On success the API responds with status 200 and a JSON object describing the group, including its `name`, its assigned `roles` and the way it was created. The group ID goes in the URL path, so fetching a different group only requires changing `GROUP_ID` and running the same command again.